# Cowork and batch vendor onboarding

Cowork is a workspace in Claude. It is available in the Claude Desktop app, and remote sessions extend it to web and mobile. Check whether your plan includes remote sessions before counting on them.

Within one Cowork session, Claude works across both your local files and your browser. Vendor onboarding shows why that combination is useful, because the job has a file side and a browser side. On the file side, Claude reads a vendor tracker spreadsheet, contract templates and vendor documents from a folder. It generates contracts such as non-disclosure agreements (NDAs) and master service agreements (MSAs), and it adds each vendor's information to the tracker. On the browser side, it fills intake forms in a procurement portal through Claude in Chrome, which is what Cowork uses for browser work.

## How files reach Claude

For a task started from Claude Desktop, Claude reaches local files through the app while the app is open. Nothing needs to be copied and pasted into the conversation. The files that Claude uses are processed on Anthropic's servers.

## How to ask

A Cowork prompt should describe the end state you want. Claude plans the steps from that description, and where parts of the workflow are independent, it runs them in parallel. A prompt for a batch of vendors can be as short as this:

```text
I need to onboard several vendors. Their documents are spread across my desktop.
For each new vendor:
- Create an NDA and an MSA from the templates
- Fill out an onboarding form
- Afterwards, add all information to the vendor tracker spreadsheet
Organize all the new documents on my desktop.
```